**Q: What should I think about before writing a practice-area guide for the legal-clinic plugin?**

A: The `/legal-clinic:build-guide` skill, in Anthropic's claude-for-legal repository, offers supervisors a six-item checklist:

- What students must know before touching a case: ethics rules, confidentiality and their scope of authority.
- The 3–5 most common student mistakes in the practice area, and how the skill should catch them.
- When a student must stop and get your sign-off.
- The reading level for client communications.
- The local rules, forms or deadlines every student should know.
- When the skill should teach versus do, with a default that you can override per document type.

You can skip through the list or use it as the interview's table of contents.